**We run several organizations on Claude Platform. Once Anthropic approves zero data retention for our company, it carries over to all of them automatically, correct?**

Don't assume that. Anthropic reviews and applies zero data retention (ZDR) requests on a per-organization basis. A customer with multiple organizations should make sure that Anthropic's Sales Team knows about them. ZDR is the arrangement, subject to Anthropic's approval, under which Anthropic does not store inputs or outputs except where needed to comply with law or combat misuse or harm. To see where things stand, Claude Platform users can confirm that ZDR is applied to their account under Settings > Privacy Controls > Data retention period.